**Effective settings in the Claude Compliance API: enforced versus configured**

What an administrator configured for an organization is not always what is in force. The Compliance API's effective organization settings endpoint, `GET /v1/compliance/organizations/{org_uuid}/settings`, reports the latter for one linked organization under your parent organization. Its values are the result after four kinds of rules have been applied: regulatory restrictions such as HIPAA, feature-availability rules, defaults for the organization type, and dependencies between features.

Three settings show how the enforced value departs from the last-stored one. The `sso_provisioning_mode` row names a configured SCIM mode (SCIM is the System for Cross-domain Identity Management) only while directory sync is enabled. The `ip_allowlist_enabled` row is `true` only when two conditions hold together: the allowlist is switched on, and it contains at least one active range. The `code_execution_network_egress_enabled` row reads `false` whenever code execution itself is off, whatever egress value was saved.

The set of rows also differs from one organization to the next. When an organization's administrators cannot change a setting, either because Anthropic policy controls it or because the organization does not have it available, that row is left out of the response. An absent row therefore means "not controllable by this organization's administrators". It does not mean the setting is off.

Each response describes the moment of the request, since the endpoint takes no snapshots. History lives in the Activity Feed, the Compliance API's event record, where changes to most of these settings appear as events. The settings endpoint answers what is in force now, and the feed answers who changed it and when.